**Worked example: tuning an interactive coding assistant on Claude Fable 5.2**

A team runs a coding assistant on Claude Fable 5.2 at `medium` effort. Users raise three complaints.

*"The screen stays blank."* Claude Fable 5.2 can produce little visible text during long stretches of tool calls, sometimes with no opening line, and this matters most in an interactive product. The team begins by checking what the client receives. It renders only `text` blocks, whereas the model's between-call updates come as progress-update `thinking` blocks that are empty under the default `thinking.display` of `"omitted"`. The team sets `display: "updates"`, a beta option requiring the `thinking-display-updates-2026-08-18` header, and renders each non-empty `thinking` block as a short status summary. Choosing `"summarized"` would have returned the updates plus summarized reasoning.

*"It keeps asking whether to continue."* The team adds Anthropic's suggested "Finishing work" system prompt text, which tells the model to persist. In Anthropic's replay of agentic coding sessions at `medium` with a version of it, sessions ending with continuable unfinished work fell by about half while output tokens grew about 30 percent. Most permission-seeking and offer-to-continue endings vanished, though list-and-stop endings remained.

*"It copies code instead of sharing it."* The team wants cleaner structure, so it adds:

```text
You are the owner and long-term maintainer of this codebase, and its design is up to you.
```

On Anthropic's small coding tasks, this sentence lifted consolidation of duplicated code from under 10 percent of runs to about 75 percent. Because a closing pull request summary from Claude Fable 5.2 often skipped small changes, the team has reviewers check the reported diff as well as the summary.